**When does editing earlier turns get rejected? A lookup procedure for Fable and Mythos models**

Starting with Claude Fable 5.1, changing earlier turns of a conversation invalidates thinking blocks, a behavior called preserved thinking. Whether the API enforces its history-editing check depends on the model, then the platform, then sometimes a date. Work through them in that order.

**Claude Fable 5.2 or Claude Mythos 5.2.** The check is enforced for every account, with no exemption for older ones, which breaks from Claude Fable 5.1. Note too that Claude Fable 5.2's thinking blocks function only in the producing account or a linked one.

**Claude Mythos 5.1.** This verified-organizations model equals Claude Fable 5.1 in capabilities, limits, per-token pricing and API behavior, apart from this very point: enforcement is on by default on the Claude API, Vertex and Foundry. New work belongs on `claude-mythos-5-2` given access, or else `claude-fable-5-2`.

**Claude Fable 5.1 on Bedrock or Vertex.** Find out when the account or project first used Claude there. On or after August 31, 2026, expect the 400. Before that date, the 400 might or might not come.

**Claude Fable 5.1 in general.** A 400 is possible but not certain, and enforcement scope is set per model, so a passing test on one model proves nothing about another. A beta of opt-in controls for preserved thinking exists on the Claude API, Claude Platform on AWS, Bedrock and Vertex. Foundry is unconfirmed.

Some combinations may never arise. Claude Platform on AWS does not offer Claude Mythos 5.1 and is not listed in the docs for Claude Mythos 5.2, which runs on the Claude API and Claude Models on Google Cloud (Anthropic managed). Confirm other platforms on its docs page.